**Q: Tool search on Claude Platform sounds like a free win. What's the catch?**

It costs a little latency. With tool search, tool definitions stay out of the context window until Claude asks for them, so Claude has to look a tool up before using it. That lookup takes one extra turn.

In return, baseline context usage drops by a lot, because the deferred schemas are not loaded upfront. The exchange is therefore a small delay for a large saving in context. It makes the most sense for agents with 10 or more tools, most of which aren't needed every turn, since those agents carry many definitions that can be left out.